**How Claude learns which tools it has**

Tool information reaches Claude through the schemas declared in a Claude API request's `tools`, which are rendered into the request itself. A sentence in the system prompt such as "You can look up orders and check stock" therefore adds input tokens while repeating what the schemas supply. Prose of this kind is called a tool recap, and removing it is one way to trim the prompt prefix during an input-token cleanup.